**Keeping Claude Desktop settings in version control**

An organization that wants a history of its Claude Desktop settings in a repository, or wants an automated pipeline to roll out changes, does not have to rely on the Enterprise Admin Console alone. Everything edited there can also be fetched and replaced as one JSON document, which fits into a version control system like any other file. The interface that provides this document is the Admin API.